Your own records and the list of MCP tunnel releases are the two places to confirm which chart version and digest a Helm command should use for a Claude Enterprise MCP tunnel. A digest printed in an error isn't a safe substitute, since it might identify a replaced chart. This matters when Helm stops with `chart reference digest mismatch`: verify both values against those references, and bring the problem to your Anthropic account team if neither one is wrong.